An issuer URL tells receivers (MCP servers and gateways) where to fetch the public keys that verify agent identity tokens from self-hosted Claude Managed Agents. It should use `https://`, have no path or trailing slash, and sit on a hostname you can keep. Serve the exported `issuer-files` directory at the root of that hostname with the content type `application/json`. A static web host is suitable. The Managed Agents server's own address is not, since the server doesn't serve keys at the paths receivers fetch.